`idmp-annotation` is the annotation skill packaged in the IDMP Plugin, the TDengine IDMP plugin in the Claude plugin marketplace. It is used both to read element annotations and to write them. The skill's description attaches a distinction to that work: element annotations are kept separate from event annotations.